A museum's digital team keeps rerunning an agent that builds a catalog dataset for an exhibition, checking the file by eye and sending it back with corrections. They want that loop to happen without them.

For a job with one checkable deliverable (an artifact, a report, a PR or a dataset), the default kickoff in Claude Managed Agents is an outcome. The team supplies a rubric, a list of explicit criteria, and the harness grades the work and iterates against it. Having no rubric yet is no reason to skip this: a starter drafted from the job description can be tuned afterwards.

The museum's visitor chat assistant is a different case. Interactive jobs, such as a chat surface or human-in-the-loop steering, and jobs that answer a stream of questions or requests start with a conversational kickoff, with no outcome attached to each answer.